An admin might grant Claude Tag a repository that already defines MCP servers and expect Claude to have those servers after cloning it. That doesn't happen. Granting a repository brings in its context files, `CLAUDE.md` and `.claude/rules/*.md`, while the MCP server configuration committed there is skipped. Connectors and attached plugins are the routes that supply a server. The file that Claude Tag doesn't load from a granted repository is `.mcp.json`.